**Falling back after a refusal when the provider lacks server support**

Not every API provider supports falling back on the server when a request is refused. For those providers, the Anthropic TypeScript SDK offers a client-side fallbacks middleware. It dates from 2026-06-09, when version 0.103.0 also introduced server-side fallbacks on refusal. Developers who need the server-side fallbacks default option, or the wider set of client-side fallback credit token types, are looking for changes made on 2026-07-24 in version 0.115.0.